**Q: How are memory suggestions presented in the comprehensive run of the productivity plugin's `update` skill?**

With `/productivity:update --comprehensive`, the skill in anthropics/knowledge-work-plugins has Claude surface entities that aren't in memory yet. New people and new projects or topics are listed with how often they were mentioned and in what context. The sample lists Maya Rodriguez with 12 mentions (design, UI reviews) and Starlight with 15 mentions (planning docs, product). Suggested cleanup appears too, such as asking whether to mark the Horizon project completed after no mentions in 30 days. Suggestions are grouped by confidence: high-confidence items are offered for direct addition, and low-confidence items are asked about.